**Decision Guide: Windsor.ai for Paid Media on LinkedIn, Amazon, TikTok and Microsoft Ads**

An advertiser whose spend sits outside Google Ads and Meta Ads can check the task at hand against what the Windsor.ai for Paid Media plugin lists in the Claude marketplace.

**If the task is on LinkedIn Ads,** the plugin can pause or enable campaigns and ads, and it can set budgets, schedules and targeting. It also creates ads from existing posts. To learn where leads came from, ask for them by company, job title, seniority or industry.

**If the task is on Amazon Ads,** check the campaign type first. The listed changes are pausing or enabling Sponsored Products campaigns and setting daily budgets. Reports cover ACoS (advertising cost of sales), ROAS (return on ad spend), search terms and products.

**If the task is on TikTok Ads,** campaigns, ad groups and ads can be paused or enabled, and budgets can be set.

**If the task is on Microsoft Ads (Bing),** budgets can be set, while pausing and enabling apply to campaigns and ad groups. Individual ads are not named for this platform as they are for TikTok Ads.

**If the task is a brand-new campaign,** none of these four entries lists campaign creation. The listing gives that ability for Google Ads and Meta Ads.

Among the four, budgets are the setting they have in common, and LinkedIn Ads is the only one whose entry mentions schedules or targeting.